Contract-Factory — Sociétés & SIREN is described in its Claude marketplace listing as free to use for consulting official data on French companies, which it takes from France's National Business Register (RNE). The same listing states that a user does not have to register first. Its English wording is "No sign-up, no account required", and the French version reads "Aucune inscription, aucun compte requis."